**We run on Claude Platform on AWS. Is RAG attribution cut down compared with the Claude API?**

*One service makes plain message calls, another will use managed agents, and both return our own retrieved articles.*

The availability is identical. Claude Platform on AWS, the Claude API, and Claude Models on Google Cloud (Anthropic managed) each offer search results, meaning `search_result` blocks of your own content with a source and title, on all models through the Messages API and through Managed Agents.

What differs is the behavior of the two APIs. Your Messages API service can place the blocks in a tool result or a user message. Your Managed Agents service can place them only in tool results, has to set `citations.enabled` to `true` on each block, and won't see citations in `agent.message` events.